A retailer's platform team is about to lock down Claude in Slack. Store-operations managers object: they like to adjust how Claude replies in their own channels and don't want to file a ticket each time.

The developer handling the rollout can reassure them. With Claude Tag read-only mode on, manual changes to reply mode (`reply_mode`) are allowed. The mode refuses many other manual changes in claude.ai and Slack, but reply mode stays editable.

Claude Tag settings that the Claude Tag API doesn't manage also stay open. An organization owner can change such a setting, and so can other people who can save it on a channel.

One consequence matters for the team's automation: a manager's later `reply_mode` change can replace a value written through the API. The Claude Tag API is a beta for Claude Enterprise organizations only.